A materials planner is asked how many gaskets to put in a request going out to new vendors. He has an order size in mind but nothing written down about how many the plant uses in a year.

The bid-comparability reference of the supplier-quote-request skill, part of Claude for Manufacturing, names three inputs for the quantities: historical usage over a stated window from the ERP (the plant's business planning system), open demand currently on the books, and forecast or estimated annual usage, clearly labelled as a forecast. It says this demand picture is worth making accurate rather than optimistic.

The reason is pricing. The reference notes that suppliers price 100 a year very differently from 10,000 a year, and that a quantity without volume context gets priced defensively, so the plant pays for that pessimism on every part.